A price worked out while customer answers are pending rests on assumptions about those answers. For that reason the `quote-build` skill in the claude-for-manufacturing plugin notes the still-outstanding answers on any quote it produces in that state, and whether it quotes depends on the estimator telling it to. According to the plugin's intake form contract, this handling is triggered by the form's `recommendation_provisional` field being true.